**`exchangeRequiredFields` returns empty**

`exchangeRequiredFields` is the TRES MCP query that the tres-wallets-upload skill, in the TRES Finance plugin for Claude Code, uses to fetch the credential fields of a selected exchange:

```graphql
query ExchangeRequiredFields {
  exchangeRequiredFields {
    requiredFields(exchangeName: "<exchange_id_lowercase>") {
      name
      type
      description
      mapping
    }
  }
}
```

When the result is empty, the skill tells Claude to inform the user that this exchange may need manual setup and to link to the guide.